**I went looking for `response.usage.thinking_tokens` on a Claude response. Wrong path?**

The count sits one level deeper. On a Messages API response in the Anthropic Python SDK, `thinking_tokens` belongs to `response.usage.output_tokens_details`, while the output token count is `response.usage.output_tokens`. Given a `response` returned by `client.messages.create`:

```python
details = response.usage.output_tokens_details
thinking = details.thinking_tokens if details else 0
output = response.usage.output_tokens
```

The middle line is the guard used in Anthropic's code for comparing effort levels: when the details object is missing, the thinking count is recorded as 0. Log both numbers for each call, so you can see how many tokens Claude spent thinking next to the output count.